The SAP MDK MCP Server, a plugin in the Claude marketplace, is listed as handling four kinds of work on apps built with the SAP Mobile Development Kit (MDK). Its listing states them in one sentence: "Create, validate, migrate, and deploy cross-platform mobile apps." These tasks make up the listing's description of AI-assisted development of MDK applications.